Three confidentiality agreements reach a paralegal at a publishing house on the same day. One is a Word attachment, one sits behind a link in the company's document system, and one was typed into the body of an email. She wonders whether she must convert them all to one format before screening.

No conversion is needed. The triage-nda skill, in the Legal plugin of Anthropic's knowledge-work-plugins repository, accepts a non-disclosure agreement (NDA) in three ways. It takes a file upload in PDF, DOCX or another document format. It takes a URL that links to the NDA in a document system. It also takes NDA text pasted directly.

She can therefore upload the DOCX, supply the link and paste the email text. If she runs `/triage-nda` without providing any NDA, the skill tells Claude to prompt her to supply one.